While planning a rollout, the infrastructure engineer at an engineering-drawing search product learns that one aerospace supplier runs its own cloud storage bucket and its own key. She has penciled in that configuration as the very first task, ahead of everything involving Anthropic.

In onboarding for Enterprise Frontier Safeguards (EFS) on Claude Platform, it comes later. The platform first checks that the customer is eligible, then creates and marks the customer's user profile, then waits for Anthropic's approval. Setting up the customer's bucket and key is the task that follows the approval step.

This task applies to a customer who holds their own key and bucket, as the supplier does. She should move it down the plan so that it sits directly after the approval check.